Players of a browser-based adventure game wait in front of a blank box while the PHP backend collects Claude's whole scene description. The developer wants to receive the response piece by piece.

Streaming fits here. The Anthropic PHP SDK supports it using Server-Sent Events (SSE), where the response arrives as a series of events. He calls `createStream` in place of `create` and loops over the result:

```php
use Anthropic\Messages\Model;

$client = new Client();

$stream = $client->messages->createStream(
    maxTokens: 1024,
    messages: [['role' => 'user', 'content' => 'Describe a ruined tower']],
    model: Model::CLAUDE_OPUS_5_6,
);

foreach ($stream as $event) {
    echo $event->type . PHP_EOL;
}
```

Each pass of the `foreach` hands over one event, and this example prints its `type`. One condition applies: the HTTP client must return the response body incrementally. When Guzzle is the PSR-18 client that the SDK discovers, it is configured for streaming automatically.